**Claude Code in CI fails with `Not logged in · Please run /login`. Nobody's there to type `/login`. Options?**

The error means the session has no valid credential. For CI or other automation where interactive login is not possible, configure an `apiKeyHelper` script, which fetches a key at startup so that Claude Code can authenticate without a person signing in.

If you were instead counting on an environment variable to authenticate the job, confirm that `ANTHROPIC_API_KEY` is set and exported in the shell that launches `claude`.